**Q:** How does Claude Code's Bash sandbox filter network traffic, and does the mechanism have a known weakness?

**A:** By default, the operating system blocks a sandboxed command's direct network connections. The command connects instead through a sandbox network proxy, which runs on your computer. The proxy checks each host against your allowed and denied domains. A host here is a website or server named by its domain, such as `example.com`, and the allowed list starts empty.

The weakness comes from what the proxy inspects. It checks hostnames, and hostname checking can leave room for domain fronting. Keep that limit in mind when you decide how much to rely on the domain lists for the shell commands Claude runs.